Sanjay, who administers Claude for a manufacturing company on an Enterprise plan, arrives with two requests from department heads. One wants Haiku turned off. The other wants a model removed from Cowork, the agentic-work tab in the Claude Desktop app, but left available in other products. He searches claude.ai's admin area for the right toggles and can't find them.

The page he is looking at is **Organization settings > Models** (claude.ai/admin-settings/models), where disabling a model sets an organization model restriction. It has limits that rule out both requests. The page has no switch for Haiku models, and none for a model that isn't generally available. It also can't disable a model for one product alone.

Sanjay can tell the first department head that Haiku can't be switched off on this page, and tell the second that a Cowork-only restriction isn't possible there.